**How do I cover a special case in an Agent Skill without writing a menu of tools?**

*My PDF Skill currently says "You can use pypdf, or pdfplumber, or PyMuPDF, or pdf2image, or..." because scanned documents need different handling.*

That list is confusing, and an Agent Skill shouldn't present multiple approaches unless necessary. Name one default, then add an escape hatch: a single alternative tied to the condition that calls for it.

````markdown
Use pdfplumber for text extraction:
```python
import pdfplumber
```

For scanned PDFs requiring OCR, use pdf2image with pytesseract instead.
````

Your scanned-document case is still handled. Claude now has a clear starting choice, pdfplumber, and a stated reason to switch to pdf2image with pytesseract.